Winning a cost search does not guarantee that a Claude configuration scores steadily. In a measured migration on a frontier-hard eval, the winner's cost cut held firm and its mean quality was comparable to the old-model baseline within noise, yet it was noisier than that baseline. Three fresh runs of the identical setup scored 11, 6 and 11 of 20. An honest report states all three findings, the extra noise included. The test this winner failed was the stability clause of its pre-registered confirm.